`ConnectorRequestBlocks.Set`, under `client.Beta.Organization` in the Anthropic Go SDK, is the beta method that sets a connector request block; the resource has neither `New` nor `Update`. It calls POST /v1/organizations/connector_request_blocks/{directory_connector_id} and returns `*anthropic.BetaConnectorRequestBlock`. `ConnectorRequestBlocks.Delete` removes a block with DELETE on that same path and returns `*anthropic.BetaDeletedConnectorRequestBlock`. Using an SDK `client` and a `context.Context` named `ctx`:

```go
var setBody anthropic.BetaOrganizationConnectorRequestBlockSetParams
block, err := client.Beta.Organization.ConnectorRequestBlocks.Set(ctx, directoryConnectorID, setBody)

var deleteBody anthropic.BetaOrganizationConnectorRequestBlockDeleteParams
deleted, err := client.Beta.Organization.ConnectorRequestBlocks.Delete(ctx, directoryConnectorID, deleteBody)
```